**Q: How do I add a hyperlink in Claude Docs from the keyboard, and how do I follow one afterward?**

Use Cmd+K on a Mac, or Ctrl+K on Windows, to make a link. Following it takes a different combination: Option+Return on a Mac, or Alt+Enter on Windows, opens the link.

That second shortcut also works on mentions. A mention can point to another doc or to a doc tab, which is one of the tabs inside a doc and unrelated to the Tab key. Select the mention first, then press Option+Return (Alt+Enter on Windows), and Claude Docs opens the mentioned doc tab or doc. The mention has to be selected for this to apply.